"Decide what to share" is an exercise in Claude Academy's AI Fluency for Small Businesses course that includes a review step before any document goes to AI. You read through the business document and mark anything you wouldn't want outside your business. The course gives four examples of what to look for: names, contact details, payment information and proprietary pricing.